**`parallel([...])`**

In the JavaScript script behind a Claude Code dynamic workflow, `parallel()` runs a batch of subagents concurrently.

```javascript
parallel([...])
```

It is a barrier: the script waits for every agent in the batch to finish and only then continues. The workflow runtime keeps up to 16 agents running concurrently (fewer on machines with limited CPU cores) and queues any work beyond that limit until a slot frees up.